**Q: If I post an idea with sample code in an issue on the Anthropic SDK for Rust, can I keep it out of the CLA by labeling it? I think there's a way.**

There is. The Individual Contributor License Agreement (CLA) v2.2 for the Anthropic SDK for Rust reads "submitted" broadly: any electronic, verbal, or written communication sent to Anthropic, PBC or its representatives. That includes, but is not limited to, electronic mailing lists, source code control systems, and issue tracking systems managed by or on behalf of Anthropic, PBC for discussing and improving the Work, meaning the products it owns or manages. An issue post can therefore count as submitted. The exception covers communication that you conspicuously mark, or otherwise designate in writing, as "Not a Contribution."